**Q: I've written a few action handlers for the email-agent demo in anthropics/claude-agent-sdk-demos. If one of them throws partway through, where does that exception end up?**

It is caught and turned into a failed result. In the demo's v2 actions design, the handler is the async TypeScript function that a template exports to carry out a one-click action, and the call to it is wrapped in try/catch:

```typescript
try {
  result = await handler(params, context);
} catch (error) {
  return {
    success: false,
    message: `Action failed: ${error.message}`
  };
}
```

A thrown error therefore comes back as an object with `success: false` and a message made of `Action failed: ` plus the error's own `message`. Whatever text you put in the thrown error appears in that result.